A restaurant manager watched a colleague's iPhone show a tappable card that opened a ready-made text. On her own phone, typing "staff meeting tomorrow" into the Claude app brings up no card at all.

Claude for iOS automatically suggests using the device's apps when it determines that would be helpful, showing a card or prompt in the conversation. This is supported on all Claude plans. When Claude isn't offering to use her apps, there are three fixes to try:

1. Make sure she has the latest version of the Claude iOS app, updating from the App Store if needed.
2. Make the request more specific, such as "Help me write a text to my team about tomorrow's meeting."
3. Restart Claude for iOS and try again.